Saved scheduled tasks in Claude Code were affected by two changes in version 2.1.329. In new signed-in sessions, most tasks saved by earlier versions need scheduling again, although `--resume` of the session they belong to still runs them. Separately, 'Exit and stop tasks' now ends the session's scheduled tasks so that they don't run again on resume, unless the user exits while Claude is responding.